**Which permission policy wins for a single tool**

When a toolset has one permission policy and the settings for one of its tools name another, the tool-level policy applies. That is the rule in the Claude Managed Agents beta on Amazon Bedrock. If the tool-level settings arrive with the policy left out, the service stores them with whatever policy the toolset had in that request. For instance, a toolset sent as `always_ask` gives `always_ask` to such settings. These tool-level settings are the toolset's `configs` entries, and the toolset's own policy is `default_config.permission_policy`.